Five basic details anchor a post-closing integration tracker in Anthropic's claude-for-legal repository: the deal code name, the target company, the close date, the deal lead and outside counsel. Claude is instructed to ask the user for them only when no saved record exists, and to save the answers once given. The record is `deal-context.md`, stored under `~/.claude/plugins/config/claude-for-legal/corporate-legal/deals/[code]/`, and the corporate-legal plugin's integration-management skill looks for it at the start of an `--init` run.